`/webhooks/zoom` is the route in the Zoom plugin's chaining example that updates in-memory meeting state, keyed by `payload.object.id`, and then returns 200. On `meeting.started` the status becomes `in_progress`, and on `meeting.ended` it becomes `ended`. A `meeting.participant_joined` event raises the participant count by one, while `meeting.participant_left` lowers it but never below zero.

```js
if (evt === 'meeting.started') state.status = 'in_progress';
if (evt === 'meeting.ended') state.status = 'ended';
if (evt === 'meeting.participant_joined') state.participants += 1;
if (evt === 'meeting.participant_left') state.participants = Math.max(0, state.participants - 1);
```